Zoom Video SDK callbacks on Windows are tied to the thread that called `joinSession()`, according to the Zoom plugin for Claude. Joining from a worker thread while the main thread runs the message loop does not deliver them. The plugin's fix is to run the message loop on the same thread that calls the SDK methods. This arrangement is wrong:

```cpp
void WorkerThread() {
    sdk->joinSession(context);  // Callbacks tied to this thread
}

int main() {
    std::thread worker(WorkerThread);

    MSG msg;
    while (GetMessage(&msg, NULL, 0, 0)) {
        TranslateMessage(&msg);
        DispatchMessage(&msg);
    }
}
```